**Q: I dispatched a task in Claude Code's agent view by pasting little more than a URL, and the row is named with my prompt text instead of a tidy label. Did naming break?**

That fallback is intended, and it arrived in Claude Code v2.1.211. A session-naming reply is supposed to label your prompt so the row has a name. Sometimes the reply answered or refused the prompt instead of labeling it, for example when the prompt was mostly a link.

Starting with v2.1.211, Claude Code discarded that kind of reply, and the row kept a name taken from the prompt text. Agent view is the research-preview screen for background sessions, opened with `claude agents`.